To learn how a particular IP practice actually works, ten to fifteen minutes of conversation establish its mix of practice areas, its jurisdiction footprint, its enforcement posture, its approval matrix and its escalation triggers. To spare re-typing, the user then hands over any existing portfolio list, brand guidelines, cease-and-desist templates, enforcement playbook and open source policy for extraction. This first-use setup in Anthropic's claude-for-legal IP Counsel Plugin is the cold-start interview, and one command both runs and re-runs it:

```
/ip-legal:cold-start-interview
```